Deleting a transcript is up to you, because Claude Managed Agents sessions are stateful and keep their transcripts until removed. Zero data retention (ZDR) eligibility is absent too, apart from self-hosted Managed Agents under Legacy ZDR. Keep both points in mind when sending `anthropic-beta: managed-agents-2026-04-01` to the Claude API so that an agent can reach an MCP server as itself, since they describe workload authorization grants (WAG), a beta that organizations obtain by request.